To tell the Claude Code Managed Settings API which RBAC Group should lose its Claude Code managed settings, the caller puts the group's ID in the URL of the `DELETE` request. The ID is a string starting with `rbac_group_`. In this API, which is in beta and limited to Claude Enterprise organizations, the delete endpoint has a single path parameter for that purpose, named `rbac_group_id`.

```
DELETE /v1/organizations/claude_code/managed_settings/rbac_groups/rbac_group_012rppKaSVsmTo6NqRDXQXNF
```